Before flagging a Claude Enterprise group as having no roles, a cleanup script should check exactly what the Admin API returned. A degraded read, where role data was temporarily unavailable, yields `null` and calls for a retry, while a group that truly has none yields `[]`. The field in question is `role_ids`. When it does contain IDs, the custom role endpoints supply the matching names and permissions.